# Troubleshooting: long tutoring sessions on the Claude API keep missing the prompt cache

**What you see.** A tutoring app uses prompt caching, which reuses a cached prompt prefix from a recent request to cut processing time and cost. Some turns miss the cache.

**First step: locate the change.** Cache diagnostics exists to explain misses. It compares a request with your previous one and reports where the prompt prefix changed.

**Cause 1: the app edits the tools array.** Suppose a calculator tool is added for arithmetic lessons and removed afterward. Use mid-conversation tool changes instead. They offer or withdraw tools partway through a conversation while the tools array stays the same, so the cached prefix remains valid.

**Cause 2: the student paused for too long.** The default cache lifetime is 5 minutes, and each use of the cached content refreshes it at no extra cost. A student who spends 20 minutes on an exercise outlasts that window. A 1-hour lifetime is available, at a higher cache write price than the default.

**Cause 3: newer turns fall after the breakpoint.** If the app placed its cache breakpoint early and never moved it, consider automatic caching. One top-level `cache_control` field puts the breakpoint on the last cacheable block and advances it as the conversation grows.

**Related change: harder questions later in the session.** Effort is the setting for how many tokens Claude spends on a response, trading thoroughness for token efficiency. To raise or lower it for later turns and keep the prompt cache, use per-message effort, set through a per-message `output_config`.